**Which Sonnet and Haiku models refuse a custom temperature?**

I'm new to the Claude API and wanted to tune `top_p` and `temperature` on one of the newer Sonnet models.

**Answer:** Claude Sonnet 5.6, Claude Sonnet 5.5, Claude Sonnet 5 and Claude Haiku 5.5 reject non-default values of the sampling parameters `temperature`, `top_p` and `top_k`. You can't tune them on those four models, so leave the fields out.

On API version `2023-06-01`, this rule is narrower than the one for Claude Opus 4.7 and later Opus models, which return a 400 even for the default value. The difference disappears on API version `2026-10-21`, where all three parameters are rejected on every model.